**Allowed API hosts**, on an authorization server connection in Claude Tag federated agent access, can contain the token endpoint's own host only when two conditions are both met. First, the token endpoint's address needs a folder of its own, like `/oauth2` in `https://auth.example.com/oauth2/token`. Second, you must list **Allowed API paths** for the connection. If either condition is missing, the token endpoint's host can't be among the allowed hosts.